**On Bedrock Mantle, could I remove a Claude tool and add it back under the same name to give it an updated description?**

No. Bedrock Mantle and Vertex offer only the `mid-conversation-tool-changes-2026-07-01` beta header, which works by reference: a `tool_addition` names a tool already declared in `tools[]` and carries no new text. Without the `inline-tools-2026-09-15` beta, no content block can change a tool's definition under the same name.

Treat each tool's text as frozen for the life of the conversation, and roll the updated description out in a new conversation. Editing the entry in `tools[]` is a poor substitute, because it restarts the prompt cache and invalidates earlier thinking blocks. The inline beta that permits redefinition is on the Claude API, Claude Platform on AWS, Claude Models on Google Cloud (Anthropic managed) and Microsoft Foundry.